**Which tier handles untrusted documents in the Month-End Closer?**

Supporting invoices and vendor statements have to be handled somewhere in Anthropic's Month-End Closer managed-agent template (anthropics/financial-services), even though the template regards them as untrusted. The job goes to a tier equipped with two tools only, `Read` and `Grep`, and given no connector at all, not even the read-only internal-gl connector held by the `rollforward` / Orchestrator tier. That restricted tier is named `ledger-reader`.